Among the session-specific values that a self-hosted Claude Managed Agents (beta) deployment carries in environment variables, one does not come from the poller. The `ant beta:worker poll` command fills in the session ID and the work item ID for the script named by `--on-work`, but it leaves out the secret that the work item has for its session. Forward that secret yourself, in the variable `ANTHROPIC_WORK_SECRET`.